**Q: Before I borrow the `AudioCapture` class from the Zoom plugin's Raw Audio Capture example: it locks a mutex and validates the buffer before writing, correct?**

Correct. In this Zoom Video SDK for Windows example from Anthropic's knowledge-work-plugins repository, the `AudioCapture` constructor opens its output `std::ofstream` with `std::ios::binary`. `OnMixedAudio`, the method that handles the combined audio of all participants, returns at once if the data pointer is null and then takes a `std::lock_guard<std::mutex>`. It writes the PCM buffer only when three conditions hold: the file is open, the buffer is non-null and the length is greater than 0. These are the relevant lines:

```cpp
// Constructor
m_outputFile.open(outputPath, std::ios::binary);

// OnMixedAudio
if (!data) return;
std::lock_guard<std::mutex> lock(m_mutex);
char* buffer = data->GetBuffer();
unsigned int length = data->GetBufferLen();
if (m_outputFile.is_open() && buffer && length > 0) {
    m_outputFile.write(buffer, length);
}
```